**Building agents before and with Claude Managed Agents: Anthropic's comparison**

Anthropic drew a before-and-after contrast when it described a Code w/ Claude 2026 session about Claude Managed Agents, a product on the Claude Platform. The contrast concerns who does the supporting work that sits underneath an agent.

| Area of work | Earlier, in Anthropic's account | Now, in Anthropic's account |
|---|---|---|
| Secure infrastructure | Took up developers' cycles | Handled by Managed Agents |
| State management | Took up developers' cycles | Handled by Managed Agents |
| Permissioning | Took up developers' cycles | Handled by Managed Agents |
| Agent loops | Reworked by developers for every model upgrade | Handled by Managed Agents |

State management refers to keeping track of an agent's information as it works, permissioning to controlling what the agent is allowed to do, and an agent loop to the repeating cycle that drives it. Anthropic's own wording for the earlier situation was: "Building agents used to mean spending development cycles on secure infrastructure, state management, permissioning, and reworking your agent loops for every model upgrade." It calls these tasks together a "layer" and says that Managed Agents now handles it for developers.

The session that carried this description was "How to get to production faster with Claude Managed Agents." It went through the basics of how a production-grade agent is built and deployed at scale, and it also included industry leaders, whose topic was the future of agentic infrastructure.